A high school history teacher asks for one change to a finished packet and wonders how much will be rebuilt: the affected page, or all of it.

In Anthropic's `k12-lesson-plan-creation` skill, the answer depends on which output path made the documents. Revisions begin as targeted edits to `lesson.json`, the lesson's common baseline file. The last instruction of Step 5d then has Claude carry the change into the documents the way that path's file says. For Docs and canvas, only the parts and pages whose content changed are updated. For Word, the documents are re-rendered. The path files are `rendering/claude-artifact.md`, used when Design is in the artifact tool's type list, and `rendering/docx.md`, used when Design isn't listed or no such tool exists. A teacher holding Word files therefore receives re-rendered documents after a revision.